### Which eligibility list applies to whom?

*We have a prospect we haven't marked for EFS yet, plus existing EFS customers from an older list version. One list for everyone?*

The newest list governs the prospect. A platform offering Anthropic's Enterprise Frontier Safeguards (EFS) checks for a new version of the eligibility list and uses it for any customer it hasn't marked yet.

Existing customers are treated differently. Anyone who was eligible at the time you first served them with EFS stays eligible, even if a later version of the list no longer includes them. The exception is when Anthropic tells you otherwise. Dropping off the list alone doesn't end an existing customer's eligibility.